The JavaScript library hosts for artifacts in Claude Desktop and claude.ai are `cdnjs.cloudflare.com`, `cdn.jsdelivr.net`, `cdn.tailwindcss.com`, `code.jquery.com`, `unpkg.com` and `cdn.plot.ly`. When a network blocks them, any portion of an artifact that relies on a library stops working. This differs from blocking Google Fonts, where artifacts switch to fallback typefaces; a library that can't be fetched has no fallback.